EBIT (earnings before interest and taxes) in this approach to valuation is gross profit minus total operating expenses. Those expenses appear as three distinct lines, for Sales & Marketing, Research & Development and General & Administrative, rather than one combined figure. Revenue, never gross profit, is the denominator for each line's percentage, and the percentages are expected to fall as revenue grows so that the forecast reflects operating leverage. Claude applies these rules when using the dcf-model skill, which Anthropic includes in the model-builder plugin of the anthropics/financial-services GitHub repository.